**My terminal is full of old environment variables from other projects. Short of reading every one, how can I tell whether `ant` is set up for Claude on Amazon Bedrock?**

Run `ant auth status` with the same Bedrock region setting that your real command will use:

```bash
ANTHROPIC_BEDROCK_REGION=us-west-2 ant auth status
```

Find the `Bedrock` row in the output. When it is marked `(active)`, the latest version of the `ant` CLI sends requests to Bedrock's `bedrock-runtime` endpoint. If the mark is missing, look for settings that take precedence over the region: `ANTHROPIC_API_KEY`, `ANTHROPIC_AUTH_TOKEN`, an `ant` profile set with `--profile` or `ANTHROPIC_PROFILE`, Workload Identity Federation variables, and settings for other cloud platforms. Unset whichever you find and run the check again.